**Why the Claude Meetings assistant left a meeting**

When the Claude Meetings assistant departs from a call, Anthropic's Compliance API writes a `meeting_assistant_updated` record with `ended` as its `action`. That action is the only one for which a reason for leaving is filled in, with codes such as `meeting_idle`, `meeting_ended`, `asked_to_leave`, `participants_not_verified` and `notice_not_posted`. A client paging through `GET /v1/compliance/activities` reads this reason from the field named `leave_cause`.